**Q: If I run `claude purge`, that wipes my Claude Code data everywhere, Anthropic's side included, right?**

No, its reach stops at your own machine. The `claude purge` command deletes data only on the computer where you run it, and whatever Anthropic stores is left untouched. Claude Code 2.1.311 (October 26, 2026) changed the command's wording to say so directly: it began stating that the deletion covers this computer only and not anything stored by Anthropic. So `claude purge` is the right tool for clearing Claude Code data locally, and it shouldn't be counted on to remove data held by Anthropic.